**The extractor stage**

The extractor is the per-item Claude stage in the pipeline built by the Claude Cookbook guide "Content policy enforcement with Claude". For each piece of content it makes a single Claude call, which reads both text and image and fills in the typed fields of the extraction schema using structured outputs. It supplies facts only, and a separate model-free rule engine decides the verdict. The Python notebook gets its `extract_fields` function from `pipeline.py`:

```python
from pipeline import compile_policies, compile_single_rule, extract_fields
```